**Is there some way to catch typos in my plugin's files locally? I'd rather not push a broken commit just to find out.**

Yes, if you have Claude Code, Anthropic's command-line coding tool, installed. Open a terminal in the folder that contains your plugin folder and run:

```bash
claude plugin validate ./your-plugin
```

When there are no problems, the command prints `✔ Validation passed`. When there are, the output lists each error or warning along with the file and field where it occurs, so fix those and run the command again. This step is optional when you prepare a plugin for the Claude plugin directory. It catches syntax and schema errors before you push, while the directory's own requirements are checked by **Validate** in the developer portal.